VIDEO_SUBSCRIPTION_REQ, `msg_type: 28`, selects one participant's video stream in Zoom RTMS. The partner-built Zoom plugin's RTMS lifecycle guide (anthropics/knowledge-work-plugins) sends it on the signaling WebSocket with `user_id`, `subscribe: true` and `timestamp`. Only one participant stream can be active at a time, and the newest successful subscription replaces the earlier selection.

```javascript
function subscribeToParticipantVideo(streamId, userId) {
  const signalingWs = signalingConnections.get(streamId);
  if (!signalingWs) return;

  signalingWs.send(JSON.stringify({
    msg_type: 28, // VIDEO_SUBSCRIPTION_REQ
    user_id: userId,
    subscribe: true,
    timestamp: Date.now()
  }));
}
```